**Should every project use tool search?**

*A teammate says tool search should be on by default in all our Claude API apps. Mine has six tools. Do I need it?*

No. The tool search tool has Claude find and load tool definitions on demand, which addresses problems that appear as a tool library grows. Standard tool calling, without tool search, is the better fit in three cases:

- You have fewer than 10 tools.
- Every tool is used in every request.
- Your tool definitions are small, at less than 100 tokens total.

Six tools puts your app in the first case, so stay with standard tool calling. Revisit the choice if you reach 10 or more tools or the definitions exceed 10k tokens.